Someone who wants to follow regulatory changes, work through complex guidances, or open subscribed and licensed regulatory content without leaving Claude has a connector built for those tasks. Insira's listing on claude.com describes these as things users can do "directly within Claude" with the Cortellis Regulatory Intelligence connector, also called the Cortellis Regulatory MCP.